Tomás leads a team of backend engineers at a logistics firm. He wants a coding assistant to start some work without being asked each time, but before he brings the idea to his team he needs to know what choices they would have to make, and he would like to see a complete example first.

The Code with Claude session on building a proactive agent workflow with Claude Code was billed as covering both needs. Its subject was routines, which its description says make Claude Code a proactive teammate that reads a repository and opens a pull request before the developer has opened their laptop. Attendees were told they would see one routine built end to end. They were also told they would learn the three kinds of decisions behind any routine: trigger, context and steering. Tomás can watch the session recording and use those three headings as his team's agenda.